**Knowing what a round involves before committing to several**

Agreeing to a series of improvement rounds on a Claude app is easier with a sense of scale. As an illustration, an eval with 40 cases repeated 3 times each means 120 runs on the selected model for a complete pass, and the approximate minutes those runs take belong next to that count. The `/claude-api hillclimb` workflow expresses this as N cases × R reps plus an estimated time, and puts it in front of the user before the number of rounds is decided.